**Review comments on a Claude Opus 4.6 deployment plan**

The plan under review lists these settings for a service that calls Claude Opus 4.6 on the Claude API and on Amazon Bedrock:

| Setting | Proposed value |
| :--- | :--- |
| Model ID, both platforms | `claude-opus-4-6` |
| Thinking | Extended thinking with `budget_tokens` |
| Effort | Left unset |

**Comment 1: split the model ID by platform.** `claude-opus-4-6` is correct for the Claude API. It is also the ID on Microsoft Foundry, Claude Platform on AWS, and both the Google managed and Anthropic managed forms of Claude Models on Google Cloud. Amazon Bedrock is the exception. There the model is reached through InvokeModel or Converse on the `bedrock-runtime` endpoint, under the ID `global.anthropic.claude-opus-4-6-v1`.

**Comment 2: replace the manual thinking budget.** Extended thinking is the mode from earlier models in which the developer fixes `budget_tokens` by hand. It is deprecated on Claude Opus 4.6. Please use adaptive thinking, where Claude Opus 4.6 decides how much to think and the effort parameter steers that choice.

**Comment 3: write down the effort assumption.** Leaving effort unset gives `high` on the Claude API for Claude Opus 4.6. Claude Fable 5.2 shares that default, but Claude Opus 5.6, Claude Sonnet 5.6, and Claude Haiku 5.5 default to `medium`. If the model ID is later switched to Claude Opus 5.6 and nothing else is changed, Claude API requests would run at `medium` in place of `high`. Setting effort explicitly keeps that change from arriving unnoticed.